**Do custom-built MCP tunnel images carry over when we upgrade? Ours include the CA certificate for our forward proxy.**

They need to be rebuilt. When you've added a forward proxy's CA (certificate authority) to the Claude Enterprise MCP tunnel images, upgrading means building those images again on the new release and then pinning the digests of the rebuilt images.

This is the second upgrade step, so it comes after the release passes verification and before you prepare the deployment. The later checks allow for it: with Helm, each rendered `image` needs a digest you verified or built for this release, and with Docker Compose you keep the images you just pinned.